**Decision guide: relying on an SSH host's own sandbox with Claude Desktop**

In a Claude Desktop SSH remote session, Claude Code runs on the host, and the sandbox for shell commands can come from your Claude Desktop policy or from the host's Claude Code managed settings. These questions cover the second arrangement.

**Does your policy define a sandbox?** It has none if `allowedEgressHosts` contains `*` and `allowedWorkspaceFolders` is unset.

**Will Claude Desktop notice a failed host sandbox?** In that case, Claude Desktop 4.16336.0 or later reports a sandbox that the host's managed settings turn on but that isn't running. It skips the check on a locally configured device, meaning one whose configuration isn't delivered by device management, the Enterprise Admin Console, or a bootstrap server. A profile containing only app-behavior keys doesn't count as delivery.

**What will you see?** Only the reasons `cannot_start` and `unsupported` are reported, using the same messages, `/status` value, and event as for a policy sandbox. The **Sandbox** row of `/status` shows up only after a report.

**Should work continue after a report?** By default the session goes on and shell commands run outside the sandbox. If you would rather have Claude Code not start, set `sandbox.failIfUnavailable` to `true` in the host's managed settings.

**Is installing the dependencies enough?** Not always. A host with the sandbox dependencies can still report `cannot_start`, such as Ubuntu 24.04 without an AppArmor profile for bubblewrap. After any fix, check the result in a new session.

**Is silence good news?** No report isn't proof that the sandbox runs. Have the user ask Claude to run the two commands documented under "Check that sandboxing works".